**Timeline of one request: `/budget-impact hiring 5 engineers`**

The Chief of Staff Agent, an example in Anthropic's claude-cookbooks repository, illustrates its expected communication flow with a single user command. Six participants take part: the user, the Chief of Staff (the main agent), the Task tool, the Financial Analyst (a subagent, which handles work delegated by the main agent), Python scripts and a post-write hook (a step triggered once a file has been written). The expected order of events is as follows.

1. The user sends `/budget-impact hiring 5 engineers` to the Chief of Staff.
2. Because the request is a slash command, the Chief of Staff expands it first.
3. The Chief of Staff delegates the financial analysis to the Task tool.
4. The Task tool asks the Financial Analyst to analyze the hiring impact.
5. To do so, the Financial Analyst executes `hiring_impact.py`.
6. The script returns its analysis results to the Financial Analyst.
7. From there the Financial Analyst generates a report.
8. Its findings go back to the Task tool.
9. The Task tool passes the subagent results to the Chief of Staff.
10. The Chief of Staff writes the report to disk.
11. It then triggers the post-write hook.
12. The hook logs to an audit trail.
13. Last, the Chief of Staff returns an executive summary to the user.

Generating the report and saving it are separate jobs in this flow. The Financial Analyst produces the report at step 7, while the Chief of Staff writes it to disk at step 10.